Ingrid runs a three-person team that builds internal line-of-business apps in Blazor, and she wants Claude to have skills for the UI controls her team uses every day: tables, drop-downs, calendars, charts and menu bars. Browsing the Claude marketplace, she finds DevExpress Blazor Components, a plugin that bundles DevExpress Blazor skills. The listing names ten areas: AI Chat, charts, gauges, Grid, Treelist, Pivot Table, Scheduler, Combo Box, Ribbon and Toolbar. Her calendar screens map to Scheduler, her menu bars to Ribbon and Toolbar, and her tables to Grid or Treelist. The plugin is filed under two marketplace categories, Engineering and Code. To use it, she opens its listing on claude.com and chooses Add to Claude.